**Recognizing a disabled endpoint at `auth.claude.com`**

Anthropic can switch off an endpoint of Claude Platform OAuth, a Beta Service whose behavior may change, and a retry loop that treats every `5xx` alike will mishandle that case. Stop retrying when a PAR (pushed authorization request), token, or revocation call gets this answer, and for revocation, reach Anthropic support or your account team. One exception applies: on a refresh, follow the refresh-failure procedure whatever the status is. The signal for a turned-off endpoint is HTTP `501` with no string `error` in the body.